`"error"` is a value of `thinking.block_binding.prefix_mismatch_behavior` in the Claude API, used with the beta header `anthropic-beta: thinking-binding-controls-2026-08-01`. A Message Batches item that sets it resolves as `errored` when one of its thinking blocks fails the prefix check, which compares the content before the block with what the block recorded. It applies to models with preserved thinking. The item's `params.thinking` would hold this JSON:

```json
{
  "type": "adaptive",
  "block_binding": {
    "prefix_mismatch_behavior": "error"
  }
}
```